The Claude Code champion kit, Anthropic's guide for team members who help colleagues adopt Claude Code, says that questions about security and data handling should be referred to the organization's administrator. The organization's deployment and data-handling policy is already configured, and champions should not improvise this answer. As follow-up resources, a champion can offer the Security and Data usage pages.